# Questions about reading Task tool data in the Python Claude Agent SDK

**Which options suit a script that monitors Claude's todos?**

```python
from claude_agent_sdk import ClaudeAgentOptions

options = ClaudeAgentOptions(max_turns=15, permission_mode="acceptEdits", env={"CLAUDE_CODE_ENABLE_TODO_TOOLS": "1"})
```

This limits the session to 15 turns and auto-approves file edits. The `env` entry matters on models where Claude Code would otherwise leave out the Task tools. From Claude Code v2.1.268, that means every model except Claude Opus 4.7, Claude Sonnet 4.6, Claude Haiku 4.5 and earlier ones. In Python, `env` is merged over the inherited environment.

**Where are a task's title and status?**

Both are in the `input` of a `ToolUseBlock`. A `TaskCreate` block gives the title through `block.input.get("subject", "")`, and a `TaskUpdate` block gives the new state through `block.input.get("status")`.

**Why can `block.input.get("taskId")` come back empty on a `TaskUpdate`?**

The streamed input is what the model emitted. Claude Code maps `id` or `task_id` to `taskId` before running the tool, but that repair never shows in the stream. Try all three keys:

```python
task_id = (
    block.input.get("taskId")
    or block.input.get("id")
    or block.input.get("task_id")
)
```

**How does a script learn the ID of a newly created task?**

The `TaskCreate` input has no ID. The ID comes with the result: the user message carrying the matching `tool_result` block has a `tool_use_result` field, and the value to read is `task.id`.

**What type is that field in Python?**

It is a plain dict. Its shape is `{ task: { id, subject, description? } }`, with `description` optional, and it matches the `TaskCreateOutput` type documented for TypeScript.